**Lab notebook: varying the output of a riddle generator on Claude Opus 4.5**

All runs use Claude API version `2023-06-01` and `claude-opus-4-5-20251101`, which has thinking off when the `thinking` field is absent. "Thinking on" means `{"type": "enabled", "budget_tokens": 4000}`.

| Run | Thinking | Sampling fields | Result |
| --- | --- | --- | --- |
| 1 | Off | `temperature` 0.6 | Accepted |
| 2 | Off | `temperature` 0.6, `top_k` 50 | Accepted |
| 3 | Off | `temperature` 1, `top_p` 0.9 | 400 error |
| 4 | On | `temperature` 0.6 | 400 error |
| 5 | On | `temperature` 1 | Accepted |
| 6 | On | `top_k` 50 | 400 error |

**Runs 1, 4 and 5.** The 0–1 range for `temperature` exists only without thinking, and only on Claude Opus 4.5, Haiku 4.5, Opus 4.6 and Sonnet 4.6. Once these models think, 1 is the sole accepted value. Claude 4.7 and later models and Claude Mythos Preview take only 1 in every case.

**Runs 2 and 6.** `top_k` of 0 or more follows a similar line. The same four models accept it with thinking off and refuse it with thinking on. Claude 4.7 and later models and Mythos Preview refuse it outright. Where it is accepted, it can go with either `temperature` or `top_p`.

**Run 3.** Each value is valid alone, so the pair caused the failure. `temperature` and `top_p` together return a 400 error even at their defaults, on the four models above, on Mythos Preview and on Claude 4.7 and later models.

Next step: keep the settings of run 2 for the generator, and send no sampling fields on the requests that think.